# Inline enforcement for Claude: before and after inference hooks

Anthropic launched inference hooks, inline data loss prevention (DLP) for Claude Enterprise, in beta on August 5, 2026. The company framed it as an answer to a requirement of security teams: every channel where employees can move sensitive data must pass through an inspection point that their own team controls.

| | Until August 5, 2026 | With inference hooks |
|---|---|---|
| Native inline enforcement | Limited to Claude Code's client-side hooks | One enforcement layer |
| Products reached | Claude Code | Claude Enterprise surfaces, including chat, Claude Code and Claude Cowork |

The difference in reach comes from where the feature is configured. An organization switches inference hooks on a single time, at the organization level, and the setting then applies across Claude Enterprise surfaces. According to Anthropic, this layer covers every such surface with no separate integration work and no per-product agent.

What gets inspected under the newer arrangement is every prompt and every tool call response. A compliance team can examine them and enforce policy before they reach Claude. For tools, the check falls between the tool and the model: after Claude calls a tool, the response is checked first and only then returned to the model. Tools connected through MCP (the Model Context Protocol), skills and plugins are all included, and the organization-level configuration covers those calls too.